**Tasks supported by the Breezy HR MCP integration**

The Breezy HR MCP integration, which links Claude to a Breezy Hire instance, lets users complete tasks using natural language. Its Claude marketplace listing calls the set "a wide range of tasks" and marks out that range with examples: viewing candidate and position data at one end, and emailing candidates and analyzing hiring pipelines and workflows at the other.